Two inputs end a chat in the Rust chatbot built in the Model Context Protocol (MCP) client tutorial. One is the word `quit` at the `Query: ` prompt, where `QUIT` or `Quit` also works because the comparison ignores ASCII case. The other is end of file on standard input, signaled by `read_line` returning 0. Pressing Enter on a blank line sends nothing and ends nothing. These rules are implemented in the `chat_loop` method.

```rust
if stdin.read_line(&mut input).await? == 0 {
    break; // EOF
}

let query = input.trim();
if query.eq_ignore_ascii_case("quit") {
    break;
}
if query.is_empty() {
    continue;
}
```